**From spreadsheet to PDF form with a check in between**

Copying spreadsheet data into 50 fields of a PDF leaves room for error. Without validation, Claude might skip a required field, name a field that does not exist, produce values that conflict, or apply an update incorrectly. An Agent Skill can counter this by ordering the job as analyze, create a plan file, validate the plan, execute and verify. The intermediate plan file that gets validated before changes reach the form is `changes.json`.